**Can I hand both OAuth tokens to the sandbox and forget about it?**

*Our coding agent works for one Linked billing customer per sandbox. Copying in the access token and refresh token at startup seems simplest.*

Copy in only the access token. With Linked billing, part of the Claude Platform OAuth beta, that token can bill only the customer it belongs to, and it lasts at most 1 hour. The refresh token never enters the sandbox. Your back end holds it, performs each refresh, and delivers every new access token to the running sandbox.

Before you run an agent this way, read section 4.1(b) of Anthropic's Linked Billing Beta Terms. Questions about that clause go to your Anthropic account team.